An operations team dreams of a single office assistant wired into all 26 services the company uses. Their spreadsheet also lists two different services under the label "tracker".

Both details conflict with the limits of the MCP connector in Claude Managed Agents (beta). One agent can declare up to 20 Model Context Protocol (MCP) servers, the remote endpoints that supply external tools and data. Server names must also be unique within the `mcp_servers` array.

The team has to trim that agent's list to 20 servers or fewer and give the two trackers distinct names, for example `bug-tracker` and `sales-tracker`. Each name then serves as the `mcp_server_name` of a matching `mcp_toolset` entry in the agent's `tools` array, which every declared server needs.